Resource linking errors and a runtime `Resources$NotFoundException` are the problems reported for one attempt at shrinking an Android app built on the Zoom SDK. Community workarounds for this approach carry no support and could stop working. The approach is Android Dynamic Feature Modules, which Zoom has confirmed it does not support for its SDK, according to the SDK Size Optimization guide of the Zoom plugin in Anthropic's `knowledge-work-plugins` repository.